A developer who wants more accurate chart answers from Claude Sonnet 5.5 might first reach for `max` effort. Tests point to a cheaper route: `high` effort plus tools was more accurate on charts than `max` effort with none, and cost only a fraction as much. For charts, then, the larger gain comes from adding a crop, zoom, or code-running tool for the image.